**The `env` block in a Claude Code settings file**

An `env` block written inside a Claude Code settings file is an ordinary settings key. It follows the normal precedence levels, highest first: managed settings, command line (`--settings`), project local (`.claude/settings.local.json`), shared project (`.claude/settings.json`), and user (`~/.claude/settings.json`). Environment variables exported in your shell work differently. They are not a level in that stack, and whether one applies over its paired settings key is decided pair by pair.